Claude API version `2026-10-21` becomes available to C# applications through a major upgrade of the client library, since that library's requests follow the API version current at its major release. A developer who wants requests to use `2026-10-21` needs to know where support begins. The starting point is 13.0.0 of the `Anthropic` package, the earliest Anthropic C# SDK version that uses it.